Sign-ups fell on Tuesday, and a customer success director wants to know why. The warehouse shows the drop clearly but holds no explanation.

Anthropic's data team observed that such answers are often not in the data model at all but spread across Slack threads, incident trackers, release notes and docs. It therefore connected Claude Tag, the basis of its Slack analytics agent, to an internal knowledge index that catalogs documents, discussions and events across the company. When a metric moves, the agent can search the index for contemporaneous context, such as an incident opened that morning, a flipped feature flag or a competitor announcement shared in a channel. The team's illustrative answer reads: "sign-ups dropped 12% Tuesday: there was a payment-service incident open 9-11am that morning, and the dip is concentrated in the affected region."